Beta was the release status that Anthropic gave on June 25, 2025 to one of the two additions it announced for the Claude app that day. The addition carrying that label let users place AI capabilities directly inside the apps, tools and games they make with Claude. It is the ability to embed AI capabilities into artifacts.